Lawve AI is a Claude marketplace plugin that offers a curated library of legal AI skills, and its listing addresses three kinds of user. These are people at a law firm, people working in-house, and people building legal tech. For each of them, the listing states the same aim: "Bring expert guidance into your workflow".